On Monday morning an HR assistant named Lena has two requests waiting. A supervisor wants the leave policy explained without legal phrasing, and a new warehouse analyst needs a checklist and a schedule for the first week.

Both match skills in the Human Resources plugin for Claude, which adds a set of HR skills at once. A skill is a saved set of instructions for one task, run by typing / and its name. For the supervisor, Lena types /policy-lookup, which finds company policies and explains them in plain language. For the new analyst, she types /onboarding, which generates an onboarding checklist and first-week plan for a new hire. Once the plugin has been added, both skills work in any chat. She reads and evaluates each result before passing it on.